**I never picked an API version in my TypeScript code for Claude. Which one are my requests using, and will it shift under me when a new one comes out?**

All requests to the Claude API use an API version, and the Anthropic TypeScript SDK (`@anthropic-ai/sdk`) determines it for you. Your requests use whichever API version was current at the time your SDK's major version was released.

The API version is therefore tied to the SDK's major version, the first number in a version such as 1.0.0. You move to a new API version by upgrading the SDK to a new major version. As one example, SDK version 1.0.0 is the first to use API version `2026-10-21`.